**Q: A colleague told me that only the morning report chain in Claude for Manufacturing should run unattended, and that we shouldn't schedule the others. Is she right?**

A: She is. Chain 3, which produces the morning report, writes to no system of record. It reads data and produces a page. It is also the only chain without an approval gate, the pause in which a person signs off before something is changed, and that is precisely why it alone may run unattended. The plugin's scheduling document calls the approval-gate posture the thing that makes unattended running safe at all, and it says that no other chain in this build should ever be scheduled.